**Should fallback credit recovery run after every Claude response, or only certain ones?**

Only after a refusal. Fallback credit (beta, header `fallback-credit-2026-07-01`) discounts a retry on another model that sends the refusal's token, so any other response is kept as is. The Python test checks that `stop_details` exists and that its type is `"refusal"`. Below, `send()` is a helper wrapping `client.beta.messages.create`:

```python
response = send("claude-opus-5-5", messages)
details = response.stop_details
if details and details.type == "refusal":
    ...  # retry on "claude-opus-4-8", reassigning response
print(response.model)
```

Here a refusal from `claude-opus-5-5` is retried on `claude-opus-4-8`. Because a successful retry replaces `response`, the value of `response.model` at the end shows which model gave the final response.